**Would I get an error if my fallback middleware were misconfigured?**

*We refactored how our Go client options are assembled for Bedrock and Vertex. Nothing failed, so I assume refusal fallbacks survived.*

A clean run doesn't prove that. In a Claude Go SDK client built with a `bedrock.With...` or `vertex.With...` option, `betafallback.BetaRefusalFallbackMiddleware` works only when `anthropic.NewClient` receives it ahead of that option. A wrong placement raises no error; the middleware just has no effect. The two placements that fail are after the platform option and attached to one individual call.

Check that the final option list has this order:

```go
client := anthropic.NewClient(
    option.WithMiddleware(betafallback.BetaRefusalFallbackMiddleware(...)),
    platformOption, // your bedrock.With... or vertex.With... option
)
```